**Q: I assumed Genspark was built as an agent for slides and spreadsheets from day one. Is that right?**

No. Genspark launched out of stealth in mid-2024 as an AI search product. It then expanded into parallel search, and later into asynchronous deep research, which ran for several minutes and emailed the user a finished analysis. Kay Zhu, Genspark's co-founder and CTO, explained the limit of the search framing in Anthropic's customer story: "If we positioned the product as search, it needed to return to the user in one second, or at most ten seconds." He added, "Ten seconds was too short for the system to do meaningful work." The Super Agent, which uses Claude to coordinate 150+ tools, launched in early 2025.